Thinking block signatures, the encrypted full thinking attached to each block of Claude's reasoning, work across the platforms that serve Claude. An account limit applies to some models: their blocks work only in the account that produced them or in a linked account. On models with preserved thinking there is a further tie, because each block is also bound to the system prompt, the tools, and the messages that come before it.